Every year, Farid refreshes the encryption keys used by his media company's systems. For the Claude Workspace that uses the company's own key, he plans to create a second key configuration and point the Workspace at it.

That plan will not work. A Workspace's `external_key_id`, the ID of its customer-managed encryption key (CMEK) configuration, is write-once. The Claude API's Update Workspace endpoint (`POST /v1/organizations/workspaces/{workspace_id}`) can attach a key, but an attached key cannot be detached or replaced.

Rotation happens in a different place. To get new key material, Farid rotates the underlying key on his organization's cloud KMS (key management service). The Workspace's `external_key_id` stays the same through the rotation, so his yearly checklist should name the KMS rotation as the step, not a swap of IDs on the Workspace.